**Q: The equity research output from the S&P Global tear-sheet skill is supposed to look more cramped than the other templates, isn't it?**

A: Yes. The skill, part of the S&P Global plugin in anthropics/financial-services, calls equity research "the densest tear sheet type" and says it should feel noticeably more compressed than the other templates, prioritizing information over whitespace at every turn. Body text is 8.5pt (size: 17), smaller than the global 9pt default, on the reasoning that every half-point matters on a one-pager. Spacing is minimized too: 6pt before section headers instead of the global 12pt, and 2pt after rules.